**How does the server judge my custom tool's risk, and does the description matter?**

I've been writing short descriptions like "Ticket helper" for my Claude Managed Agents custom tools. Now I want to switch one to `auto`.

**Answer:** The description matters, so rewrite it. In Claude Managed Agents (beta), `auto` is the permission policy under which the server determines whether to allow a call, deny it, or ask you. For a custom tool, which your application runs itself, the server relies on the tool's name and description. The description should therefore state what the tool changes.

"Ticket helper" doesn't do that. For a tool named `add_ticket_note`, a better description is "Add an internal note to one support ticket and return the note ID."